# Five misconceptions about message threads in the Claude SDKs

Message threads (beta) let the Messages API hold a conversation briefly so that later requests send only new messages. Recent SDK releases, such as Python `anthropic` 2.2.0 and TypeScript `@anthropic-ai/sdk` 1.2.0, include a thread helper that manages them.

**"The tool runner threads only on request."** It is the reverse. Where the SDK release has the helper and the platform supports threads, the beta tool runner threads by default. Opting out takes `thread=False` in Python's `tool_runner(...)` or `thread: false` in TypeScript's `toolRunner({ ... })`, given when you create the runner.

**"A refused thread ends the tool loop."** The runner's thread uses `continue_unthreaded`. After `thread_unsupported_request`, the runner repeats that turn without `thread` and never adds the field again in that run.

**"A helper I create myself falls back the same way."** It does so only if you ask for `continue_unthreaded`. Otherwise `thread_unsupported_request` and `thread_fingerprint_mismatch` reach your code, and a conversation that the API can't store is replayed in full every turn.

**"Forking clears out old reasoning."** A `fork` keeps `thinking` and `redacted_thinking` blocks. Changing `system` or `tools` invalidates them, and can produce a 400, on Claude Fable 5.2, Claude Mythos 5.2, Claude Fable 5.1, Claude Mythos 5.1, Claude Opus 5.6, Claude Opus 5.5, Claude Sonnet 5.6, Claude Sonnet 5.5 and Claude Haiku 5.5. To lose the blocks, delete them from `messages` in the helper's `params` and build a new thread from those.

**"The helper recovers dropped streams."** It does not retry them. Call its send method with no messages to re-send the interrupted turn. Also read every streamed turn to the end or close it, which frees the thread for the next turn.